**Q: Someone moved off our team. Where do I check who's on my shared Claude project and take them off?**

Everything happens in the project's sharing menu, which is part of project sharing on Claude Team and Enterprise plans. The menu lists all current members along with their permission levels, so it answers the question of who has access.

To take a person off the project, the project creator clicks that member's current role and selects "Remove access." If you created the project, that's you. If you would rather adjust the person's access than end it, open the same sharing menu and select a new role for them, for example moving them from "Can edit" to "Can view."